**The renewal path for a setup-issued MCP tunnel certificate**

In Claude Enterprise, an MCP tunnel's server certificate comes either from you or from the tunnel's setup component. When a setup-issued certificate expires or fails to renew, the repair takes place in the cluster or on the first Docker Compose host. An install where you issue the certificate skips this path, since you renew it yourself. So does an added Docker Compose host: it never renews, and instead receives a copy of the first host's certificate, renewed there if needed.

The path has five stages. It opens with setup: if the last setup run failed, run it again. The renewal run comes next.

Stage three is conditional. A renewal log with `setup did not finish the change to a new CA` or `run init first` means setup must run, and the owner of the certificate authority (CA) decides how. A CA created by the setup component requires setup with a new token, whereas a CA you created lets setup run without one. The renewal is then repeated, and it skips if setup already issued a new certificate.

Stage four puts the certificate in use. Helm operators delete each pod still in `Init` so it restarts; Docker Compose operators copy the certificate to any added hosts.

The last stage corrects whatever stopped the daily renewal or the manual run. On Helm, read the logs of the CronJob's failed Jobs and check the egress policy's `cert-renew` rule. On Docker Compose, check the renewal schedule.

Research preview tunnels follow this path only on release 3.0.0 or later.